Choosing how to split work in Claude Code depends on where you want to be and where the result should land. If the outcome of a side task should return to the conversation you are in, have a subagent do it with `/subtask`. If you want to move into a copy of the conversation personally, run `/branch`. If a copy should run as a background session while you stay put, the command is `/fork`, which launches a forked subagent instead when agent view is off.